**Q: Am I right that the ip-legal `clearance` skill won't tell me a mark is clear, even when it finds nothing?**

A: Yes. The `clearance` skill (`/ip-legal:clearance`) in the ip-legal plugin of Anthropic's claude-for-legal repository says it never concludes that a trademark is clear. That item heads its list of things it does not do, with the note "Ever. The loudest guardrail in the plugin." The skill is a first-pass triage that produces a flag list. A "no obvious conflicts" result means only that the triage didn't find anything, and the skill warns that clients have been sued over marks that passed a knockout search. A clearance opinion requires a full professional search and the judgment of registered trademark counsel.